Kwame, a data engineer, can tell at a glance when a pipeline change is wrong, yet he stares at a blank file when he tries to write down what he is checking for.

Delba de Oliveira's July 22, 2026 article on verification loops in Claude Code has advice for a developer who struggles to articulate a verification check: ask Claude for best practices first and edit from there. The reasoning is that the developer's version probably differs on a few specific points, and those differences are exactly what should be captured.

Kwame would ask Claude for best practices on reviewing pipeline changes, read the answer, and mark each place where his own habit departs from it. The edited text, with those departures written in, is the check he can encode as a skill in a verification loop, where Claude checks and attempts to fix its work.